Suppose a TypeScript app asks the Claude API for a long report with `max_tokens: 16000`, and the text breaks off before the last chapter. One field in the Messages response shows whether the output limit was the cause. When the request's token limit is what halted generation, `stop_reason` comes back as `"max_tokens"`. The developer can respond by raising the `max_tokens` value in the request or by switching the call to streaming.

```typescript
const hitLimit = response.stop_reason === "max_tokens";
```